**Is there an `always_deny` policy?**

*Looking for `always_deny` or similar so my agent never touches a certain tool. Can't find it.*

Claude Managed Agents (beta) has three permission policy types, and none of them removes a tool: `auto`, `always_ask` and `always_allow`. A policy answers the question of when an enabled tool runs. It may run unchecked (`always_allow`), after your approval (`always_ask`), or according to the server's decision to allow, deny or ask (`auto`). In each case the tool remains part of the agent.

What you want is a separate action. To take the tool out of the agent entirely, disable that tool rather than looking for a stricter policy.